Every Monday, a sales dashboard generates a slide deck through the Claude API using Anthropic's ready-made PowerPoint capability. The developer has tuned the prompts carefully and does not want an upstream update to alter the setup between one week and the next.

The ready-made capability is an Anthropic pre-built Agent Skill, `pptx`, and these Skills are versioned. Their versions are written as dates, in a format like `20251013`, and Anthropic releases new versions as it makes updates. Specifying an exact version gives stability. In the Python SDK, the version goes in the `container` value of the Messages request, as a string:

```python
container = {
    "skills": [
        {"type": "anthropic", "skill_id": "pptx", "version": "20251013"}
    ]
}
```

Here `20251013` shows the date format. The request also needs the code execution tool, which all Skills require.